Handing research to a colleague so they can continue from the point where it stopped is possible for people on Claude's Team and Enterprise plans. Anthropic named these two plans for the sharing ability in its December 15, 2026 announcement, which tied the feature to Claude Science, its scientific research product, now running inside Claude instead of as a separate app.